`skills/start/SKILL.md` is one of the primary entry skills of the Zoom Plugin, the Zoom developer plugin in anthropics/knowledge-work-plugins. Its role is to be the default routing entry point. The plugin's README lists it as the `/start` slash workflow, which begins with a Zoom app idea and routes the user to the right product and build path.